Priya runs IT for a group of companies that share one parent organization. A colleague mentions that he can suddenly administer the whole parent organization, and she wants to know when that happened and what he holds now.

The Compliance API activity feed answers this. `GET /v1/compliance/activities` returns an activity of type `parent_organization_member_updated` when a parent-organization admin role is granted to a user or changed for them.

```
GET /v1/compliance/activities?activity_types[]=parent_organization_member_updated
```

In each result, `user_id` is the user whose parent-organization admin role was set, and `role` is the role that user now holds on the parent organization, meaning the role after the change. The `action` field tells Priya whether the role was newly granted (`"added"`) or an existing one was changed (`"role_changed"`); it can also be `"unspecified"`.